**Check your own files first when Claude Code blocks an MCP server**

Before contacting an administrator about an MCP server that Claude Code won't reconnect, open your user settings at `~/.claude/settings.json` and the project's `.claude/settings.json`. A restriction you can edit yourself, such as a `deniedMcpServers` entry matching the server, may be the cause, and changing or deleting it is the fix. Only when those files hold no explanation should you ask the administrator to identify the managed setting. This procedure applies to the message `MCP server <name> is blocked by enterprise managed policy`.